Every run of Lindiwe's research agent should start in the same kind of container and receive the same opening instructions. She has a long list of setup messages and wonders how many she may send, and whether she could send none at all.

Two required arguments of the `anthropic_beta_deployment` resource in the Anthropic Terraform provider cover this. A deployment is a configured instance of an agent, and sessions are created from it. `environment_id` is the ID of the environment that defines the container configuration for those sessions. `initial_events` lists the events sent to each session immediately after it is created. The list needs at least 1 event and allows at most 50, so Lindiwe cannot leave it empty and must fit her setup within 50 events.

```terraform
environment_id = "env_011CZkZ9X2dpNyB7HsEFoRfW"
initial_events = [
  { user_message = { content = [{ text = { text = "Compile yesterday's orders into report.md." } }] } },
]
```

The ID and prompt above are sample values.